**Worked Example: A 401 While Embedding a Zoom Meeting in Unreal**

Suppose a developer is embedding Zoom meetings in an Unreal project with the Meeting SDK and receives a 401 error. She opens the Meeting SDK Unreal 5-Minute Preflight Runbook, part of the partner-built Zoom plugin in Anthropic's knowledge-work-plugins repository, and works through it.

*Step one: take inventory.* The runbook lists the credentials the integration requires. She needs the Meeting SDK app credentials, which are a Client ID and Secret. She needs a Meeting SDK signature/JWT, and it has to be generated by a backend. She also needs the meeting identifiers, `meetingNumber` and the password, plus a ZAK for host start flows when one is needed. All of the items that apply to her flow are present.

*Step two: read the symptom.* The runbook's decision tree ties 401 and signature errors to three possible causes. The claims in the backend signature may be wrong, there may be time skew, or the app credentials may not match. She checks the claims, checks for skew, and then compares credentials. In this example the backend was signing with credentials from a different app, and she corrects the mismatch.

*Step three: verify the fix.* The runbook offers three short tests that it calls quick probes, and she runs each one.

1. Initialization and authentication succeed before any attempt to join or start.
2. The join or start flow completes once on the target platform, with no stale state.
3. The core media controls for audio, video and share respond to the expected events.

The first probe is the one most directly tied to her original error, because it shows that authentication now passes before the application tries to enter a meeting.